To get an answer from Claude with no up-front reasoning, a developer first finds out which off value the model takes. Claude Haiku 5.5 takes `"disabled"`, Claude Sonnet 5.5 takes `"between_tools"`, and some models take neither; no model accepts both. The chosen value goes in a Messages API request as `thinking.type`, and it must be the only field inside `thinking`. A Python SDK request to Claude Sonnet 5.5 passes:

```python
thinking={"type": "between_tools"}
```